An open-source maintainer keeps a second checkout of his repository for a bug-fix branch and wants Claude Code to move into it. He has also noticed leftover directories from agent work whose pull requests he merged long ago.

These checkouts are git worktrees, and Claude Code 2.1.105 made two changes for them. The `EnterWorktree` tool gained a `path` parameter, which switches into an existing worktree. The worktree has to belong to the current repository, as his bug-fix checkout does.

The leftovers relate to how he merges. He squash-merges pull requests, combining their commits into one, and stale agent worktrees with a squash-merged PR used to be kept indefinitely. Version 2.1.105 improved the stale agent worktree cleanup so that it removes worktrees whose PR was squash-merged.